**Could Anthropic's transcript writer overwrite a file that's already in the customer's EFS bucket?**

S3 refuses such a write. In the Enterprise Frontier Safeguards (EFS) Amazon S3 Terraform file for a customer-held bucket, the transcripts role's policy, `anthropic-efs-transcripts-<bucket_name>`, lets the source identity `anthropic-efs-transcripts` call `s3:PutObject` on `transcripts/*` under this condition:

```hcl
Condition = {
  StringEquals = {
    "aws:SourceIdentity"                             = "anthropic-efs-transcripts"
    "s3:x-amz-server-side-encryption"                = "aws:kms"
    "s3:x-amz-server-side-encryption-aws-kms-key-id" = aws_kms_key.retention.arn
  }
  Null = { "s3:if-none-match" = "false" }
}
```

Three things are required of every upload: a request for SSE-KMS encryption, the full ARN of this bucket's key, and an `If-None-Match` header. With that header present, a write to an object name already in use is rejected.